**`thinking` and `redacted_thinking` in a retained tail**

`thinking` and `redacted_thinking` are the two block types to strip from recent turns that client-side compaction keeps verbatim after a summary. Text and tool calls in those turns stay. The rule applies to Claude API models with preserved thinking, such as Claude Fable 5.2 and Claude Opus 5.5, where a thinking block's signature records all the messages before it, and replacing those messages with a summary is an edit. A rolling keep-last-N scheme loses the tail's reasoning in this way each time it compacts.